No-approval lists and narrower stopping conditions are two ways to reduce unnecessary approval requests from Claude Fable 5.2. The list names the routine steps that the model may take on its own, because a general instruction to act more freely is too vague. Stopping conditions need review since one like "stop and review at the first error" can block autonomous work, and unneeded ones should be removed or narrowed. Risky or irreversible actions still call for the developer's own confirmation step.